Every morning, someone at a small accounting software vendor exports the newest support tickets and feeds them to a script that classifies them with Claude. The team's developer wants this to happen regularly with nobody clicking export.

A pull-based integration of Claude ticket routing automates that routine. Her code pulls the latest tickets from the support ticket system on a given schedule and routes them at pull time. Each scheduled run fetches what is new, classifies each ticket's intent with the Claude API, and routes it. Her code starts the exchange, whereas in the push-based approach the ticket system starts it by sending a webhook event.

She wraps the script in a service and picks a pull frequency carefully. Pulling too often might make unnecessary calls to the ticket system, and pulling too rarely might make routing overly slow.